# How to Handle Report Size Errors in the Claude API's Beta Organization API

A report request in the Claude API's beta Organization API can fail because there is too much usage to return. Two error codes cover this, and they call for different responses.

**Step 1: Read the error code.** Both errors arrive with HTTP status 400, as do the other five documented codes (`approval_required`, `human_review_not_available`, `invalid_tag_value`, `legal_attestation_required` and `organization_not_eligible`). The status alone therefore cannot identify the problem. Look at the `error_code`, which every one of these errors carries in its `details` object:

```
BetaReportPageTooLargeErrorDetails
  error_code: "report_page_too_large"

BetaTooManyReportGroupsErrorDetails
  error_code: "too_many_report_groups"
```

**Step 2: For `report_page_too_large`, shrink the page.** This code says that the page you asked for holds more usage than a single page can contain. Send the request again with a lower `limit`, then page through the remainder of the report.

**Step 3: For `too_many_report_groups`, change endpoints.** Here the overflow concerns a day: some day in the report has usage spread over more groups than the report is able to return. The error message names the endpoint to use instead, so read the message and send the request there.

The unit that overflowed separates the two cases. A page with too much usage is solved on the same report through `limit` and paging, while a day with too many groups is solved by moving to the endpoint that the message names.